**Q: I always check the face on an edited reference image before I spend credits on the video segment. Is that what the QuickDesign pipeline expects too?**

Yes. The QuickDesign plugin's UGC video pipeline tells Claude to verify that a reference image edited with nano-banana-2 still preserves the person's identity before submitting the video segment that uses it. If the face has drifted, Claude is to re-generate the edit.

The pipeline also lists skipping this identity check among the things not to do for angle-shifted reference images. It notes that nano-banana-2 occasionally drifts the face on hard angle changes, and that the edit should be regenerated before the image goes to Seedance, the video model that renders each segment.